**What preprocessing does `integrate_cross_system` do before any model training starts?**

This pipeline function, from the sysVI batch-correction reference in the scvi-tools skill (bio-research plugin, anthropics/knowledge-work-plugins), first labels each dataset with its system name, meaning the dictionary key such as `"Smart-seq2"`. It joins the datasets with `sc.concat`, keeps only the genes common to all of them, and copies the counts into `adata.layers["counts"]`. Then it selects highly variable genes with the `seurat_v3` flavor, using the system label as the batch key and the counts layer as input.

```python
adata.layers["counts"] = adata.X.copy()

sc.pp.highly_variable_genes(
    adata,
    n_top_genes=n_top_genes,
    flavor="seurat_v3",
    batch_key=system_key,
    layer="counts"
)
```